**From planning to benchmarking in six steps**

The path opens with planning and data rules in "Lay the groundwork" and moves to supplying background in "Give AI the context and goals it needs." Next come "Build good habits for working with AI" and, for handing over whole workflows, "Learn to work agentically." Testing what is possible follows in "Find the edge of Claude's evolving capabilities," and measurement closes it in "Set benchmarks for the progress that matters to you." These are the six sections of Claude Academy's beta course AI Fluency for Scientists.